**Can a plugin I install rearrange or replace Claude Code's system prompt under sec-default?**

No. The sec-default mod continues `prompt.compose` past the user tier, where a person's plugins sit, so the system prompt's list of sections is what the organization's tiers, the built-ins and the engine's own composition make it. Your plugin cannot drop, reorder or rewrite a section, change the facts the list is composed from, or answer with a list of its own. One side effect follows from how the event works: the engine raises `prompt.compose` only when some loaded plugin hooks it, so where sec-default is seated every render of the system prompt runs the chain.